# Postmortem: cache misses after a forecast assistant's feature toggle

**Symptom.** A Python assistant on `claude-opus-5-6` (Claude Messages API) lost its prompt cache hits whenever an operator switched weather lookups off.

**Cause.** The toggle made two edits to the request.

1. It deleted `get_weather` from `tools`. That array comes first in the cached prefix, so editing it invalidates the cache for the whole conversation.
2. It added a sentence to the top-level `system` field. That field precedes every message, which makes it good for stable, cacheable instructions, but changing it invalidates everything that follows.

**Fix.** The toggle now appends one mid-conversation system message. A `text` block carries the instruction, which applies as a system instruction rather than user text. A `tool_removal` block (beta) withdraws the tool by name.

```python
client = anthropic.Anthropic()

tools = [{
    "name": "get_weather",
    "description": "Get the current weather for a location.",
    "input_schema": {
        "type": "object",
        "properties": {"location": {"type": "string"}},
        "required": ["location"],
    },
}]

response = client.beta.messages.create(
    model="claude-opus-5-6",
    max_tokens=1024,
    betas=["inline-tools-2026-09-15"],
    tools=tools,
    messages=[
        {"role": "user", "content": "Should I pack an umbrella?"},
        {
            "role": "system",
            "content": [
                {"type": "text", "text": "Live weather lookups are switched off."},
                {
                    "type": "tool_removal",
                    "tool": {"type": "tool_reference", "name": "get_weather"},
                },
            ],
        },
    ],
)
```

`get_weather` stays declared, earlier turns remain byte-identical, and the cache still hits.

**Practices adopted.** The full tool set is declared in `tools` up front and that array is never edited. When the operator turns lookups back on, a later system message with a `tool_addition` block re-offers the withdrawn tool.